Finding the cause of a failed MCP server in Claude Code takes a manual run. Copy everything after the lone `--` in the `claude mcp add` command you used, and execute it in your terminal:

```bash
uvx --from "mcp[cli]==2.4.0" mcp run /path/to/server.py
```

A missing server file then shows up plainly as `File not found: /path/to/server.py`. This step is needed because the status check leaves the cause out: for the same wrong path, `claude mcp list` reports only `✘ Failed to connect — CONNECTION_CLOSED: Connection closed`.